Media handling that begins too early in a Zoom RTMS pipeline is a sign of faulty session gating, meaning the logic that keeps the pipeline inactive until the lifecycle has started. The Zoom plugin's RTMS 5-Minute Preflight Runbook, in the anthropics/knowledge-work-plugins repository, wants the kickoff to be event-triggered and wants the pipeline deactivated on a stop event. Three events are listed as valid triggers for starting work:

- `meeting.rtms_started`
- `webinar.rtms_started`
- `session.rtms_started`